**Does `max_tokens` cover only the visible answer?** I set ours tightly around the reply length on Claude Sonnet 4.6, with no thinking, and I'm about to point the same requests at Claude Sonnet 5.

**Answer:** It covers more than that. `max_tokens` is a hard limit on total output, meaning thinking and response text together. On Claude Sonnet 4.6, requests without a `thinking` field produced no thinking, so the reply had the whole allowance. Claude Sonnet 5 runs those same requests with adaptive thinking by default, and any thinking draws on that allowance too. Revisit the value before you switch. Since you had thinking off before, it's also worth trying Claude Sonnet 5 with thinking on at lower levels of the effort parameter, which trades intelligence for speed and cost.